**On the dark Claude button, what color is the focus outline supposed to be?**

It takes the text color, which on the dark button is `#FAF9F5` and on the light button is `#141413`. The outline is 2 pixels wide and sits 2 pixels out from the button, and a 2-pixel ring in the fill (background) color surrounds the button. The rule is set on `:focus-visible`:

```css
.claude-button:focus-visible {
  outline: 2px solid var(--claude-button-text);
  outline-offset: 2px;
  box-shadow: 0 0 0 2px var(--claude-button-fill);
}
```

The focus outline doesn't scale when you resize the button. This applies to the sign-in and Linked billing buttons of Claude Platform OAuth, a Beta Service that can change and might not be suitable for production use.